**Post-incident review: one edit request, three changed lines**

This hypothetical review concerns a Python application that gives Claude the text editor tool (`str_replace_based_edit_tool`) through the Messages API.

*What happened.* A response from `claude-opus-5-6` came back with `stop_reason: "tool_use"` and a `tool_use` block carrying the `str_replace` command, which swaps the text in `old_str` for the text in `new_str`. The `old_str` value, `return False`, occurred three times in `primes.py`. All three lines were rewritten, and no earlier copy of the file existed.

*Where the write came from.* Claude only asks for an edit, and the application performs it. The handler, `handle_editor_tool(tool_call)`, reads `command` and `path` from `tool_call.input` and uses `match command:` to choose among `"view"`, `"str_replace"`, `"create"` and `"insert"`. Its replacement branch read:

```python
case "str_replace":
    text = read_file(file_path)
    write_file(file_path, text.replace(input_params["old_str"], input_params["new_str"]))
```

Here `read_file` and `write_file` are the application's own helpers.

*Gaps and fixes.*

1. The branch never counted matches. An implementation should ensure a replacement matches exactly one location. With several matches, it now leaves the file alone and returns a `tool_result` with `"is_error": true` and the content "Error: Found 3 matches for replacement text. Please provide more context to make a unique match."
2. Inputs went straight to disk. All of them are now validated, to prevent unintended changes.
3. The helpers for reading, writing and modifying files were written without backup functionality, which is worth considering when the editor implementation is first initialized because it allows recovery from mistakes. Important files must always be backed up before edits are allowed, and the application now does so.